Claude Cowork produces polished output that carries citations back to the real files and messages, according to Anthropic's Claude Cowork product guide. The guide presents this as output a user can trust and contrasts it with "plausible-sounding text assembled from nothing." Claude Cowork is a version of Claude that reads and writes files on the user's computer and uses the user's connected work apps.